**Design note: Claude API access for a Java service behind a private SPIRE discovery provider**

*Context.* A Java service has a SPIFFE identity from SPIRE and will call the Claude API through Workload Identity Federation, exchanging its JWT-SVID (a signed identity JWT) for an Anthropic access token. The SPIRE OIDC Discovery Provider is unreachable from the public internet.

*Setup path.* We create the federation issuer, service account and federation rule with the Claude Console wizard: open `platform.claude.com/keys/workload-identity`, click **Connect workload**, select **Custom OIDC**. Sending the same values to the Admin API is the alternative.

*Issuer keys.* We take the `keys` array from `curl https://oidc-discovery.prod.example.com/keys` and register it as `"jwks": {"type": "inline", "keys": [...]}`. Anthropic makes no request to `issuer_url` in this mode and only checks it against the token's `iss` claim.

*Rotation.* SPIRE's default is to rotate JWT signing keys with the CA (`ca_ttl`, 24 hours), so the inline JSON Web Key Set changes at that pace. We enable a SPIRE Server BundlePublisher plugin with `format = "jwks"`; the options are `aws_s3`, `gcp_cloudstorage` and `k8s_configmap`. It pushes the keys to external storage whenever they rotate, and our job then updates the issuer through the Admin API. The job adds each new key before workloads present it and deletes old keys after their tokens expire, since leftovers remain trusted indefinitely.

*Token delivery.* A token provider is not accepted by the Anthropic Java SDK. We therefore run spiffe-helper, a sidecar that keeps the JWT-SVID in a file, and point `ANTHROPIC_IDENTITY_TOKEN_FILE` at that file.